# Code review: a team setup script for Claude Code prompt suggestions

The pull request aims to switch off prompt suggestions (the next prompts Claude Code proposes after a response) for every engineer in the organization. A second, separate script collects suggestions from an automated job.

```bash
# onboarding.sh
export CLAUDE_CODE_ENABLE_PROMPT_SUGGESTION=false
```

```bash
# nightly.sh
claude -p "List follow-up work" --prompt-suggestions
```

**Comment on `onboarding.sh`.** For one person, this export is valid. It disables suggestions entirely and takes precedence over the `promptSuggestionEnabled` setting. An individual could get the same result by setting `promptSuggestionEnabled` to `false` in their settings file or by turning off **Prompt suggestions** in `/config`.

It doesn't enforce anything across the organization, though, since each engineer controls their own shell. Please have an administrator make two changes in managed settings instead:

1. Set `promptSuggestionEnabled` to `false`.
2. Under the managed `env` key, set `CLAUDE_CODE_ENABLE_PROMPT_SUGGESTION` to `false`.

The second entry matters because, without it, a user's own environment variable could re-enable the feature.

**Comment on `nightly.sh`.** Opting in with `--prompt-suggestions` is right, as print mode (`-p`) produces no suggestions by default. The flag goes together with streaming JSON output and verbose mode:

```bash
claude -p "List follow-up work" --output-format stream-json --verbose --prompt-suggestions
```

With those options, a `prompt_suggestion` message follows each turn that generates one. Don't fail the job when none shows up. The generator passes over very short conversations and cold prompt caches, so a single short `-p` query may emit nothing of that type.